Claude Desktop 18.57950.2 and later hides saved SSH and cloud logins from sandboxed commands in Code sessions in two cases. The logins include `~/.ssh` (apart from `known_hosts`, `allowed_signers`, and public keys), `~/.aws`, and `~/.config/gcloud`.

- Claude Code's own settings turn on the sandbox, whether they are the user's, a repository's, or managed settings.
- Claude Code managed settings tighten the sandbox by setting `sandbox.failIfUnavailable`, `sandbox.network.allowManagedDomainsOnly`, or `sandbox.filesystem.allowManagedReadPathsOnly` to `true`, or `sandbox.allowUnsandboxedCommands` to `false`.